**Anthropic auto-disabled my Claude Managed Agents webhook endpoint overnight. Is it gone for good, and if I get it back, will the missed events come through?**

You can get the endpoint back, but the missed events won't be sent. Claude Managed Agents webhooks (beta) disable an endpoint automatically in three cases: it returns a `3xx` redirect, its URL resolves to a non-public IP address, or deliveries fail continuously for a sustained period. All three are reversible. Read the endpoint's `disabled_reason` to see which applies, resolve the issue, and re-enable the endpoint in the Claude Console, unless you have replaced it with a new one.

Events emitted while the endpoint was disabled aren't replayed. To catch up on what changed overnight, list or fetch the affected resources through the API.